Ralph Loop, the plugin that runs Claude in a loop with the same prompt until the task is complete, comes with one piece of advice about prompts. Its listing in the Claude plugin marketplace says: "Write prompts with explicit completion criteria and success metrics for best results." The prompt in question is the one passed to the `/ralph-loop` command, which the plugin re-feeds to Claude automatically between iterations.